**Inputs needed before a tear sheet is generated**

When someone requests a company tear sheet without saying who will read it, Claude is instructed to ask for the audience. If the request gives only a ticker, an initial query such as the company info tool supplies the full company name. Comparable companies and a page length preference are optional, and a stated length replaces the audience's default. Company, audience, comparables and length make up the maximum of four inputs collected in "Identify Inputs", the first workflow step of the tear-sheet skill in S&P Global's plugin in the anthropics/financial-services repository.